**Keeping Claude's request alive across login**

Someone clicks **Continue with Claude** while adding your connector, comes back to your product, and the server no longer holds the request that Claude made. One cause in this beta sign-up flow is the server's own login logic: it issues a fresh session and leaves the request behind in the previous one. Move the request into the fresh session whenever your server performs a session reset at login.